**The `workspace_ids` list on our federation rule shows just two workspaces. Can I read that as the rule's reach?**

Only if `applies_to_all_workspaces` is `false`. While that argument is `true`, the rule is enabled in every workspace, whatever `workspace_ids` holds.

In that state, several actions that look as if they change access merely edit the list. Creating or destroying an `anthropic_federation_rule_workspace` with the Anthropic Terraform provider is one. Someone enabling or disabling the rule in a workspace outside Terraform is another.

For the list to define the rule's reach, set `applies_to_all_workspaces` to `false` and set the rule's own `workspace_id` in the same apply.